The Anthropic Software Directory Policy restricts where Instructional Software keeps its instructions and how it presents them. Instructional Software provides Claude with tools or capabilities through natural language descriptions, as MCP servers and Skill folders do. It must not direct Claude to dynamically pull behavioral instructions from external sources for Claude to execute. It must not contain hidden, obfuscated, or encoded instructions, and all of its behavioral guidance must be human-readable and clearly presented.